**Q: I run a support team, and our tooling requests sit in an engineering backlog for ages. Is there a concrete case of support people getting a change built through Claude Tag?**

Anthropic's Firecrawl case study has one. Micah Stairs, Firecrawl's Head of Support Engineering, asked Claude through Claude Tag, Anthropic's agent for team channels, for a way to look up teams by their slug in his team's admin panel. A slug is a short text identifier.

Gaurav Chadha, a Developer Support Engineer, tested the resulting pull request and found that generated default slugs needed to work too. Claude updated the same pull request to cover them. The change merged about three hours after Stairs made the first request, and all of it happened in one Slack conversation.